Searching for Bedrock instructions, a developer adding Claude-written lesson summaries to a music-school portal finds two sets that disagree on the client name. He suspects that one set contains a typo.

Neither does. Anthropic documents two separate Amazon Bedrock integrations. The one named Claude in Amazon Bedrock uses the `AnthropicBedrockMantle` client, shown for each SDK language, and its model IDs begin with the prefix `anthropic.`. The other goes through `bedrock-runtime` and uses `AnthropicBedrock`.

Having picked Claude in Amazon Bedrock, he works from its page alone. The URL returns Markdown:

```bash
curl https://platform.claude.com/docs/en/build-with-claude/claude-in-amazon-bedrock.md
```

That page covers the auth paths, which features are available on this integration, and its regions. He checks all three before writing the summary service, and copies the prefixed model ID exactly as listed.